Claude 4.7 is the dividing line for choosing a PHP SDK release on Amazon Bedrock. At or above that line, Bedrock accepts API version `2026-10-21`, the one sent by `anthropic-ai/sdk` 1.0.0 and everything after it. Below the line Bedrock does not accept that API version, so a project calling an older Claude model stays on the package's 0.x series by installing it this way:

```bash
composer require "anthropic-ai/sdk:^0.61"
```